`/claude-api build-eval` is the command that the single-agent-loop-kit's Baseline step hands eval building to. Claude tells it what evals were found, so that it adapts and extends them instead of starting over. The requested set covers each subagent roughly in proportion to its traffic and includes multi-turn tasks if the product is conversational. It also has a task for every chain of subagents that the inventory lists in `chains_with` and that the coupling map shows in production, since shared context matters most in those chains.